After a conference ends, Andre, the events coordinator at a trade association, has a list of chores: find the outdated announcements, remove a registration page, move the recap higher on the homepage and send the edits for approval.

If the site runs on Agility CMS, the Agility CMS MCP server from the Claude marketplace gives an AI assistant content and page tools for such work. `get_content_item` and `get_content_items` retrieve content. `delete_content_item` and `delete_page` remove items and pages, and deletes require typing DELETE. `reorder_page_modules` deals with the order of modules, which the listing names, along with zones, as what pages are composed from. The set also includes `manage_content_workflow` and `manage_page_workflow`; the listing says that the server moves items and pages through approval. Andre describes each chore in natural language.